conversation-quality is one of the skills in the Telnyx AI plugin, listed in the Claude marketplace on claude.com. It interprets synthetic Telnyx conversation quality records and does two things with them. First, it counts the errors that the records report. Second, it compares measured p95 response latencies, meaning 95th-percentile response times, against a chosen threshold.